A retired teacher has never paid for Claude. His daughter, an Ultra subscriber, offers him a free week, and he wants to know what happens on day eight.

What she is offering is one of the extra guest passes from Claude's Holiday 2026 promotion. Each pass gives a friend who is new to paid Claude 7 days of Pro. After those 7 days, the plan renews at Pro's regular price where he lives, unless he cancels, so he should cancel if he only wants the trial week. If he goes on to pay for a plan, his daughter gets $10 in usage credits, which expire one year after she receives them. The Guest Pass Terms at https://www.anthropic.com/legal/guest-pass-terms apply.